# Troubleshooting: Claude Fable 5.2 acts differently with unchanged prompts

These symptoms can appear after prompts are carried over to Claude Fable 5.2 (`claude-fable-5-2`), even when no other code changed. Effort is the parameter that controls thinking depth. Its levels are `low`, `medium`, `high`, `xhigh`, and `max`, and the API default is `high`.

**Symptom: easy questions are slow or costly, although the prompt says "answer directly without deliberating."**
Claude Fable 5.1 usually obeys a line like that. In Anthropic's testing, it did not stop Claude Fable 5.2 from thinking at `medium` effort or higher, and from `high` upward Claude Fable 5.2 thinks ahead of almost every reply. Lower the effort level for the easy turns.

**Symptom: a long, multistep task stops partway.**
Claude Fable 5.2 sometimes closes a turn with work outstanding. The ending may be a list of remaining items, an offer to continue, or a halt at an ordinary obstacle. Check the effort setting, because this happens more often at `low` and `medium`. This interacts with the previous fix: reduce effort on the easy turns specifically, since long tasks are where early endings occur.

**Symptom: the user sees almost nothing while tools run.**
Claude Fable 5.2 can work through a long run of tool calls while writing little user-facing text. Its first tool call may also come with no statement of what it is about to do. Sparse text during such a run is a known behavior of this model.

**Symptom: the prose reads as choppy.**
Search the prompt for a hard cap on sentence length. Claude Fable 5.2 sticks closely to style rules, and that kind of limit can produce choppy writing.